When a user says "Find new companies matching our ICP" (ideal customer profile), the request is for net-new companies and not for accounts already in the Common Room workspace. The same reading applies to "Find fintech companies in London I haven't talked to". In the partner-built Common Room plugin from the GitHub repository anthropics/knowledge-work-plugins, the Prospector usage guide lists the likely object type for both phrasings as `ProspectorCompany`.